**Troubleshooting: a memory store is missing from the list**

*Symptom:* A call to the Claude API's beta List Memory Stores endpoint (`GET /v1/memory_stores`, sent with `anthropic-beta: agent-memory-2026-07-22`) succeeds, but a store that you expected is not in the results.

*Check whether the store is archived.* The endpoint leaves archived stores out unless asked for them. Setting the boolean query parameter `include_archived` to `true` brings them in; its default is `false`.

*Check whether you read only one page.* Without a `limit`, a page holds no more than 20 stores. The parameter can be set anywhere from 1 to 100, so even the largest page cannot show a longer list in full. If the response's `next_page` is a string, send that value as the `page` query parameter and look again. You have seen everything only once `next_page` is `null`.

*Check the creation-time window.* Two optional date-time parameters narrow the results. `created_at[gte]` keeps stores created at or after the time given, and `created_at[lte]` keeps those created at or before it. Because both bounds are inclusive, a store created exactly on a boundary is returned, but one created outside the window is filtered out.

This request includes archived stores and uses the largest page size, with no time filter:

```bash
curl "https://api.anthropic.com/v1/memory_stores?include_archived=true&limit=100" \
    -H 'anthropic-version: 2026-10-21' \
    -H 'anthropic-beta: agent-memory-2026-07-22' \
    -H "Authorization: Bearer $ANTHROPIC_API_KEY"
```